A catering company on Microsoft Foundry has stitched together cron jobs and scripts so that an agent can plan menus and draft supplier orders. The developer wants to stop maintaining that scaffolding and would like the agent's sandbox to run on the company's own server.

Managed Agents and self-hosted sandboxes match those wishes, but Foundry supports neither, and Google Cloud Vertex AI does not either.

| Platform | Managed Agents | Self-hosted sandboxes |
|---|---|---|
| Claude API | beta | beta |
| Claude Platform on AWS | beta | beta |
| Amazon Bedrock | beta | No |
| Vertex AI | No | No |
| Microsoft Foundry | No | No |

Needing both features, the developer chooses the Claude API or Claude Platform on AWS. Amazon Bedrock covers only half of the plan: its Managed Agents beta uses a different SDK client, has fewer features and offers no self-hosted sandboxes.